# Design note: three time settings on a local MCP server entry

A `stdio` entry in Claude Desktop on 3P's `managedMcpServers` key, which runs an MCP server as a local command, has three settings measured in seconds. Each governs a different moment.

| Setting | Governs | Default |
| - | - | - |
| `startupTimeoutSec` | Wait for the server to start and list its tools | 120 |
| `envHelperTtlSec` | Age of a cached `envHelper` result | 300 |
| `toolTimeoutSec` | Wait for one tool call | the MCP tool call timeout |

**Startup.** `startupTimeoutSec` covers both launch and the listing of tools.

**Cached environment.** `envHelper` is a script that prints environment variables for the server. Its cached output is judged against `envHelperTtlSec` when the server starts or restarts. Suppose the helper returns tokens valid for 180 seconds. Under the default of 300, a server that crashes on an expired token can restart with that same token until the cache ages out. A TTL of 180 or lower avoids this.

**Tool calls.** For Claude's calls to this server, `toolTimeoutSec` stands in for `mcpToolTimeoutSec`. Only whole numbers from 5 to 3600 are accepted; 2, 4000 or 30.5 would be ignored. A server cannot buy extra time by sending progress messages. Time a user spends on a sign-in or consent step mid-call is counted too, which is why a server that asks for sign-in deserves a generous limit.

An entry for a slow-starting server with short-lived tokens and long calls:

```json
{
  "name": "reports",
  "transport": "stdio",
  "command": "/opt/acme/reports",
  "envHelper": "/opt/acme/env.sh",
  "envHelperTtlSec": 180,
  "startupTimeoutSec": 240,
  "toolTimeoutSec": 900
}
```